Two gaps make a single-field test unreliable for spotting turns that a safety classifier stopped in Claude Managed Agents. The stop reason of such a turn may read `"end_turn"`, and its details may be `null`. Each field covers for the other, so the test accepts `"refusal"` from either. In Python, with the `session.status_idle` event parsed into a dictionary:

```python
details = event.get("stop_details") or {}
types = (event["stop_reason"]["type"], details.get("type"))
refused = "refusal" in types
```

The fields being read are `stop_reason.type` and `stop_details.type`. Managed Agents refusal reporting is in beta on Claude Platform on AWS and the Claude API.